**How do I construct the Anthropic Python client on Cloud Run when I'm using Workload Identity Federation?**

Pass a `WorkloadIdentityCredentials` object as `credentials`. It takes a function that returns a Google identity token, plus the IDs of your federation rule, organization, Anthropic service account and workspace.

```python
import os
import anthropic
import google.auth.transport.requests
import google.oauth2.id_token
from anthropic import WorkloadIdentityCredentials


def fetch_google_identity_token() -> str:
    request = google.auth.transport.requests.Request()
    return google.oauth2.id_token.fetch_id_token(request, "https://api.anthropic.com")


client = anthropic.Anthropic(
    credentials=WorkloadIdentityCredentials(
        identity_token_provider=fetch_google_identity_token,
        federation_rule_id=os.environ["ANTHROPIC_FEDERATION_RULE_ID"],
        organization_id=os.environ["ANTHROPIC_ORGANIZATION_ID"],
        service_account_id=os.environ["ANTHROPIC_SERVICE_ACCOUNT_ID"],
        workspace_id=os.environ.get("ANTHROPIC_WORKSPACE_ID"),
    ),
)

message = client.messages.create(
    model="claude-opus-5-6",
    max_tokens=1024,
    messages=[{"role": "user", "content": "Hello from Cloud Run"}],
)
```

The function is passed by name, without calling it, so the SDK can invoke it again later. Once the client exists, `client.messages.create(...)` is an ordinary Claude API call, and the SDK takes care of the token exchange and refresh.